**`*` in `allowedEgressHosts` with `allowedWorkspaceFolders` unset**

`allowedEgressHosts` is the Claude Desktop setting that produces the network sandbox for shell commands in Code sessions, and `allowedWorkspaceFolders` is the one that produces the filesystem sandbox. If `allowedEgressHosts` contains `*` while `allowedWorkspaceFolders` is unset, Claude Desktop turns on neither sandbox. The rule is about the two conditions holding together: the `*` entry in the first setting and no value for the second.